**What to print when a number can't be retrieved**

Suppose QuickBooks payroll accounts are unavailable during a run, so labor cost can't be pulled. An estimate, a number rounded toward a guess, or last period's value reused without comment would each put an unsupported figure into a report that the owner may act on or forward. The report should instead show the line as "n/a" and say why, for instance "QuickBooks payroll accounts unavailable this run." Claude receives this rule from the report-builder skill in Anthropic's Small Business plugin.